The SP Connection for Claude in PingFederate is one of two places to edit when fixing an SSO/SCIM email mismatch in a Claude Enterprise or Console organization. In its Attribute Contract Fulfillment, source the `email` attribute from the same LDAP or data store attribute that the outbound SCIM provisioning channel uses. With a custom IdP adapter, the adapter's contract must include the canonical email attribute, correctly mapped through to the SP connection. Update SCIM provisioning to that same source too: the SP connection and the outbound channel are updated independently. A full sync follows.